Ravi's company reaches Claude through Google's cloud. A friend told him that a single terminal command sets up Claude on GitHub pull requests, and he is about to try it on his team's repository.

That command is `/install-github-app`, the quickstart for Claude Code Action, and it is not available for his case. The quickstart method is only available for direct Anthropic API users. People who use AWS Bedrock, Google Vertex AI or Microsoft Foundry are directed to a separate document in the anthropics/claude-code-action repository:

```
docs/cloud-providers.md
```

The action supports all three of those providers, and only the setup route differs. Since Ravi's team is on Google Vertex AI, he should skip the quickstart and follow the setup instructions in that file.